**Our air-gapped Linux fleet is a mix of Ubuntu and Debian, and one team asked for an RPM. Which machines can run the offline Claude Desktop package?**

Only the Ubuntu machines can, and only those on Ubuntu 22.04 or later. The offline package of Claude Desktop on third-party (3P) for Linux is a `.deb` meant for networks that can't reach `downloads.claude.ai`, and it supports two architectures: x64 and Arm.

The `.deb` format can mislead people here. Debian isn't supported, even though the file is a `.deb`. The team that asked for an RPM can't get one, because no RPM package exists. Plan the offline rollout for your Ubuntu 22.04 or later devices, whether they are x64 or Arm.